To lay out a new hire's pay component by component, Anthropic's `human-resources` plugin uses a table that starts with annual base salary and ends with total first-year compensation. Between them are equity, stated as shares or units together with the vesting schedule, a signing bonus where one applies, and a target bonus expressed as a percentage of base where one applies. This is the Compensation Package table in the offer template produced by the `/draft-offer` skill.